A board game publisher keeps its unannounced titles in a repository that a handful of designers use. To save effort, a developer considers granting Claude access to it once for the whole Slack workspace.

Access like this comes through a Claude Tag Bundle, a named set of repositories, credentials, and similar tools, attached with the Claude Tag API (beta, Claude Enterprise organizations only). A channel's members can use its Bundles through Claude. A Bundle attached to a workspace also reaches that workspace's channels, including public ones, so the shortcut would let members of public channels use the repository through Claude.

Sensitive Bundles should be attached only to private channels. The developer should send a target of type `slack_channel` with the `slch_` ID of the designers' private channel, and leave the `slack_workspace` type for access meant for the whole workspace.